**An event without a profile ID, logged after a schema switch**

Suppose an organization's Access Transparency transparency log (a beta feature of the Claude Compliance API) has moved from schema `0x01` to `0x02`, and an event arrives with no `user_profile_id`. The log still writes it under `0x02`: after a switch, all new entries use that schema until the next one starts, whether or not its optional fields are present. Entries written earlier remain `0x01`, with their bytes and hashes untouched for good. The result is one log with entries, called leaves, of more than one leaf version.